**I'm new to the Compliance API and see `delegation_result_policy` on some agent update entries. What is it, and what do the values mean?**

On a `ccr_agent_updated` activity in `GET /v1/compliance/activities`, `delegation_result_policy` reports the Claude Code agent's review policy, after the update, for Claude Tag tasks that use a member's personal connectors. There are four values:

- "choice": each member chooses.
- "review": members review every result.
- "direct": reviewing every result is not offered.
- "default": the update removed the agent's own value.

Owners set this policy for the whole organization, and they do so on the organization-level agent. It takes effect on the Enterprise plan only. You see the field on some entries and not others because it is present only when the update included it.